Belvo MCP, a connector that lets Claude use a person's own financial information, is described in Belvo's Claude marketplace listing as having three benefits. Users can get a clearer picture of where they stand financially. They can understand patterns that they might not notice on their own. They can also think through decisions with answers based on their real numbers. These benefits are Belvo's own description of the connector.